**Q: Does Anthropic publish anything on how to test a Claude Code slash command before I share it with people?**

Yes. Anthropic's claude-plugins-official GitHub repository contains the plugin-dev plugin, and that plugin has a skill called command-development, which covers writing Claude Code slash commands. Among the skill's reference files is `testing-strategies.md`, located at `plugins/plugin-dev/skills/command-development/references/testing-strategies.md`. It lays out strategies for testing slash commands before deployment and distribution.

The file gives its reasons for testing up front. Testing ensures that commands work correctly, handle edge cases and provide a good user experience. It adds that a systematic testing approach catches issues early and builds confidence in command reliability.